# Style sheet for Claude Approvals conditions

A condition in `.claude/approvals.yml` is the value of an `if` key. These conventions keep it valid and make it mean what you intend.

**Shape.** Write `true`, `false`, or a single string in double quotes. The left side names a fact, as in `"pr/files_changed > 50"`, or a classifier, as in `claude/code_review = pass` or `repo/change_risk <= medium`.

**Comparing and joining.** Six operators are available: `=`, `!=`, `<`, `<=`, `>`, `>=`. Capitalize `AND` and `OR`, and add parentheses when both appear.

**List facts.** `pr/authors` and `pr/approved_by` take `ANY` or `ALL` in front. Drop both when testing for an empty list, as in `"pr/approved_by = empty"` or its `!= empty` counterpart.

| The condition makes the verdict | Write | Risk of the other word |
| :- | :- | :- |
| Lighter | `ALL pr/authors` | `ANY` lets one listed author relax the rule for everyone else's commits |
| Stricter | `ANY pr/authors` | `ALL` lets one unlisted author turn the condition off |

**Inner quotes.** Single-quote a login, a branch pattern, and a whole `!` item in a list of people. Leave a team, a `bot:` name, and a fact without a `!` bare.

```yaml
if: "ALL pr/authors = ['ana-acme', acme/payments]"
```

```yaml
if: "ANY pr/authors = [humans, '!acme/interns']"
```

**Approvers.** `"ANY pr/approved_by = acme/security"` looks at accounts with write access that approved the current diff. Authors and Claude are never in that list, and a bot's approval counts only when the people list on the right includes that bot.